When listing which features apply to a Google Cloud deployment of Claude, an administrator should mark one as not covering requests to Claude Models on Google Cloud (Google managed). That feature is Access Transparency. The gap is part of the terms to know when adopting Enterprise Frontier Safeguards (EFS), the beta offering on Google Cloud's Agent Platform that stores encrypted copies of covered prompts and responses in the customer's Cloud Storage buckets.